A data engineer's nightly job asks Claude Code for machine-readable output describing failed imports. After a colleague edits the description of that output's shape, the job stops with exit code 1 and no answer at all. The log shows:

```text
Error: --json-schema is not a valid JSON Schema: data/type must be equal to one of the allowed values
```

The job uses Claude Code's `--json-schema` flag in non-interactive mode. When the schema passed to that flag fails JSON Schema compilation, `claude` exits with code 1 and never runs the prompt. The useful part is the text after the second colon: it is the validator's diagnostic, and it names the keyword or location that failed, here `data/type`. She fixes that part of the schema and reruns the command. Versions before v2.1.205 gave no such error and produced unstructured output.